A developer generating release notes is tired of stripping introductory sentences from replies. She wants the output to open directly with a list item.

The Claude Messages API lets her write `assistant` messages herself, and position decides what they do. An `assistant` message placed last in `messages` is a prefill, which is text that Claude continues. It sets how the response starts, for example in a fixed format or without a preamble. An `assistant` message anywhere else isn't a prefill.

Only Claude 4.5 and earlier models that aren't retired on her platform accept one; all other models return a 400 error. This Python SDK example uses Claude Opus 4.5, which is deprecated on Anthropic-operated platforms:

```python
import anthropic

message = anthropic.Anthropic().messages.create(
    model="claude-opus-4-5-20251101",
    max_tokens=1024,
    messages=[
        {"role": "user", "content": "List release notes: faster search, new dark mode."},
        {"role": "assistant", "content": "1."},
    ],
)
```